Finding the right registration to shut down is the first task when an organization has App Attest apps spread over several workspaces. One list holds them all, with a **Workspace** column naming each owner and a **Workspace** filter for narrowing the view. After locating the row, click its three-dot **More actions** menu, pick **Revoke**, then confirm, knowing that the action can't be undone. The list is the Claude Console's **App integrations** page, which covers apps authenticating with `.appAttest` in Claude for Foundation Models (beta, Swift).